**I call `claude -p` from scripts and don't want hooks, plugins or memory involved. Is there a stripped-down mode, and will my normal login work with it?**

The `--bare` flag, added in Claude Code 2.1.81 (March 20, 2026), was built for scripted `-p` calls. It skips hooks, LSP, plugin sync and skill directory walks, and it fully disables auto-memory.

```
claude --bare -p "Summarize this repository"
```

A login based on OAuth or the keychain will not work, because `--bare` disables both kinds of auth. It requires either `ANTHROPIC_API_KEY` or an `apiKeyHelper` supplied via `--settings`. Version 2.1.83 (March 25, 2026) later made `--bare -p` about 14% faster to the API request.